**The first-colon split for Claude's cited extraction lines**

The first-colon split converts lines of a cited "field: value" answer from the Claude API into names and values. Lines without a colon are skipped, spaces are trimmed from both halves, and names outside the requested fields are discarded, which removes extras such as a closing note. In this Python code, `lines` is a list of strings already rebuilt from the response's text blocks:

```python
wanted = {"grass_color", "sky_color"}
record = {}
for line in lines:
    if ":" not in line:
        continue
    name, value = line.split(":", 1)
    name, value = name.strip(), value.strip()
    if name in wanted:
        record[name] = value
```